Claude can give its concentration to a single analysis when a request asks about one thing only, for example whether a pictured part suits polymer, with no need to balance metal, ceramic and wood in the same prompt. This benefit is called focused attention. It comes from using a parallelization workflow, in which a complex task is divided among simultaneous specialized requests whose results are combined at the end.